A pest control operator wants to see quickly how big each potential client is, how far he would have to drive, and whom to ask for at the front desk.

Three columns in the XLSX prospect list from the lead-finder skill, part of Anthropic's Small Business plugin, hold those details. The skill's output template defines "Size" as employees, locations, or revenue band. "Location" gives the city and the distance from the owner, so the figure is measured from the operator himself. "Contact" gives a name and title, or the word "unknown".

A row may therefore describe one business by headcount or by number of sites, and it says "unknown" where no person was identified. Contact is among the first six columns, which the template says are what gets used. Size and Location sit among the later columns kept as evidence.